# How to start an eval runner from the claude-api skill's scaffold

An eval for a Claude-powered application needs a runner, the program that feeds each input case to the app and grades the output. When the project has no runner to adapt, the claude-api skill supplies one at `shared/evals/report/runner-scaffold.mjs`.

1. Copy `runner-scaffold.mjs` into the project's repository.
2. Fill in its three functions: `loadCases`, `runCase` and `gradeCase`.
3. Run it with `node` or `bun`, whichever is on PATH. The command line accepts `--variant`, `--model`, `--reps` and `--timeout-s`.
4. Expect the first run to exit with code 2. The scaffold's harness-integrity gate blocks execution until the user runs it once with `--approve-harness`. A coding agent that builds the eval leaves this flag for the human to pass.

Approval records a sha over the runner file, over any lockfile that sits beside the runner or in the directory it is run from, and over `_state.json.harness_paths`.

Beyond the three functions, the machinery is already written:

- filenames that account for reps (repeated runs of a case), with resume
- handling of frozen pairwise references
- a read-only `_state.json`
- jittered backoff
- a wall-clock ceiling for each case
- an assertion on the served model
- the harness-integrity gate
- a failure sidecar

These pieces are shaped for hillclimbing, the loop that tries new variants of the app round by round and compares them with the baseline. Starting from the scaffold therefore means that a later `v2` variant costs one flag, with no refactor of the runner.